**My Agent Skill checks forms against the same fixed rules every time. Do I describe the rules in prose, or ship code? And if code, how do I refer to it?**

Ship code. For deterministic operations, where the same input should get the same treatment, write a script such as `validate_form.py` and bundle it, in preference to asking Claude to generate validation code. Pre-made scripts are more reliable than generated code and keep results consistent across uses.

Then make the intent explicit in the Skill's instructions, because a script can be either executed or read:

- Execute: "Run `analyze_form.py` to extract fields"
- Read as reference: "See `analyze_form.py` for the extraction algorithm"

Running is the most common case. Reading as reference suits complex logic.